**How To: Draft and Record the Questions Back to a Customer**

This procedure describes how the `customer-inquiry-intake` skill in Anthropic's Claude for Manufacturing plugin has Claude handle open questions on a request for quotation (RFQ). It applies once the manufacturability check has passed without a hard stop.

1. **Include the two drawing items that always become questions.** If a drawing or part has no revision stated, ask for it, because the quote has to name the revision it is priced to. If the customer mentioned a pending change, ask about that too. It puts the quoted revision at risk, and it sits in the register of missing information with the customer's own words as its source.

2. **Write an email, not a checklist.** Produce one clear list as text that the estimator can send, sequenced the way a person would ask. Give enough context that the customer need not reopen the file. The skill regards a bulleted list of field names as a to-do list, and says a short note "is what gets the answer back today."

3. **Save the exact text.** Keep the email word for word in the intake form's `open_questions` field, numbered as sent. A later chat can then match each answer to its question without guessing. If the estimator says they edited the email before sending it, store their version instead.

4. **Score without waiting for replies.** The bid/no-bid recommendation runs at once on what is known, since most RFQs arrive with at least one gap and waiting would stall nearly all of them. While questions remain open, mark the recommendation provisional and name the specific unanswered questions that would change it, so the estimator knows which reply to chase.